Reminders that vanish after one turn are the goal for a developer of a campsite-reservation backend agent. She has added `role: "system"` entries with `clear_at: "next_user_message"` to her history and now needs to know how her Python code opts in.

These entries are turn-scoped system messages, a beta feature of the Claude API that requires the header `mid-conversation-system-clear-at-2026-08-21`. With the Anthropic Python SDK, she calls the beta messages method and names the header in the `betas` list, next to the model, token limit, tools and history:

```python
import anthropic

client = anthropic.Anthropic()

response = client.beta.messages.create(
    model="claude-fable-5-1",
    max_tokens=16000,
    betas=["mid-conversation-system-clear-at-2026-08-21"],
    tools=tools,
    messages=messages,
)
```

Here `tools` is her list of tool definitions and `messages` is the running conversation. Because the call sits inside her agent loop, each request to Claude Fable 5.1 carries the header.